**Why a natively installed Claude Code changes version between starts**

If you installed Claude Code with the native installer, you may start it and find a newer version than last time. Claude Code looks for a new release at launch and again at intervals during use, then downloads and installs it in the background. The new version applies at the next start. This behavior is called auto-update. It can be turned off completely, and the release channel determines whether releases arrive right away or on a delayed stable schedule.